Military and Veteran Family Assistant, a Claude connector that offers a reviewed list of programs for military and veteran families, provides three tools. Its Claude marketplace listing names them as follows:

- `get_program`
- `search_programs`
- `start_here`

The connector as a whole only looks things up, and it is free to use without signing in.